`InitSDK(initParam)` initializes the Zoom Meeting SDK for Linux. It takes a filled `InitParam` and returns an `SDKError`, which is compared with `SDKERR_SUCCESS`. The code includes `zoom_sdk.h` and uses `USING_ZOOM_SDK_NAMESPACE`. The example in the Zoom plugin for Claude sets two URLs, the language and two boolean options, as shown here.

```cpp
#include "zoom_sdk.h"

USING_ZOOM_SDK_NAMESPACE

void InitMeetingSDK() {
    SDKError err(SDKERR_SUCCESS);
    InitParam initParam;

    initParam.strWebDomain = "https://zoom.us";
    initParam.strSupportUrl = "https://zoom.us";
    initParam.emLanguageID = LANGUAGE_English;
    initParam.enableLogByDefault = true;
    initParam.enableGenerateDump = true;

    err = InitSDK(initParam);
    if (err != SDKERR_SUCCESS) {
        std::cerr << "Init meetingSdk:error" << std::endl;
    }
}
```